A brewery's inventory service uses a Claude Enterprise MCP tunnel, deployed with a certificate authority (CA) and key that its own engineer generated. The CA expires in four months, and he had planned to act in the final week.

That is too late. The setup component issues every server certificate for 90 days and refuses a CA that expires sooner than that, so he must finish the replacement more than 90 days before the expiry date.

The procedure that fits is **Replace your own CA**. It applies only to installs where a CA and its key were supplied, shown by `caSecret` in Helm values or `--ca-dir` on the Docker Compose `setup` service. The restriction exists because these steps put the CA key in the deployment. Installs with no supplied certificate, or with a supplied server certificate, use different procedures.